**File by file: the `data/` directory of a manual MCP tunnel**

Deploying MCP tunnels for Claude Platform (research preview) with the Helm chart and no programmatic access means producing the TLS material yourself with `openssl` 1.1.1 or later. `TUNNEL_DOMAIN` below holds the tunnel's domain.

**`ca.key` and `ca.crt`** form a self-signed certificate authority (CA):

```bash
openssl req -x509 -newkey rsa:2048 -nodes \
  -keyout data/ca.key -out data/ca.crt \
  -days 3650 -subj "/CN=mcp-tunnel-ca" \
  -addext "basicConstraints=critical,CA:TRUE" \
  -addext "keyUsage=critical,keyCertSign,cRLSign" \
  -addext "subjectKeyIdentifier=hash"
```

The three extensions are written out so that the CA meets the certificate requirements no matter what defaults your distribution's `openssl.cnf` carries. You register `ca.crt` in the Claude Console. You keep `ca.key` in durable, secure storage, since it signs the next server certificate when renewal comes.

**`tls.ext`** lists the server certificate's extensions:

```bash
cat > data/tls.ext <<EOF
subjectAltName = DNS:${TUNNEL_DOMAIN},DNS:*.${TUNNEL_DOMAIN}
authorityKeyIdentifier = keyid,issuer
extendedKeyUsage = serverAuth
EOF
```

The wildcard entry is required: the subject alternative name (SAN) has to include `*.<tunnel-domain>`.

**`tls.key` and `tls.crt`** are the server's key and certificate. The tunnel's proxy listens on plain WebSocket, and this certificate secures the inner TLS that travels within that stream.

```bash
openssl req -newkey rsa:2048 -nodes \
  -keyout data/tls.key -out /tmp/server.csr \
  -subj "/CN=${TUNNEL_DOMAIN}"
openssl x509 -req -in /tmp/server.csr \
  -CA data/ca.crt -CAkey data/ca.key -CAcreateserial \
  -out data/tls.crt -days 90 \
  -extfile data/tls.ext
```

Two lifetimes result from these commands: 3650 days for the CA and 90 days for the server certificate. The separate extension file exists for compatibility, because `-copy_extensions` is available only from OpenSSL 3.0, while `-extfile` also runs on 1.1.x.